**Q: Instagram and Facebook tips from the `content-creation` skill in Anthropic's marketing plugin?**

For Instagram, the skill advises visual-first captions that use storytelling hooks and line breaks for readability. Hashtags can go either in the first comment or at the end of the caption.

Facebook calls for a conversational tone. The skill makes two claims about engagement on that platform: questions drive comments, and shorter posts, meaning those under 80 characters, get more engagement for links. The 80-character figure is therefore tied to link posts specifically. The skill is part of the anthropics/knowledge-work-plugins repository.